**Management events: seven groups, two reasons**

Management events are CloudTrail's category for control-plane operations. On Claude Platform on AWS, seven groups of IAM actions fall into it. Workspace, external key, telemetry destination, compliance and rate limit increase request actions qualify as organization-scoped control-plane operations. Vault and webhook actions qualify on different grounds: they hold secrets, namely vault credentials and webhook signing secrets, and they benefit from default-on audit logging. CloudTrail treats all other actions as Data events.